**An advisor left one version behind**

Requests come back with a 400 error when the executing model has moved to Claude Fable 5.2 or Claude Mythos 5.2 and its advising model is still Claude Fable 5.1 or Claude Mythos 5.1. An advisor can't be less capable than the executor it supports. The correction belongs in the definition of the advisor tool, a beta feature: set its `model` to `claude-fable-5-2` or `claude-mythos-5-2`, the only advisors these executors accept.